"Do we need to fix this null before traffic gets credited to the customer?" asks an engineer at a company that sells a code-scanning tool to security teams. They have just registered a client with Anthropic and noticed this in the response:

```json
{
  "programs": {
    "cyber": null
  }
}
```

Nothing in it blocks attribution. The response is a Claude API user profile, the record that stands for one end customer. Its `programs` field gives that customer's status in each Anthropic program that the API reports, such as the Cyber Verification Program. Anthropic fills the field in, so it must be left out of the create request.

Attribution, meaning the link between a request and a customer, doesn't use `programs`. It depends on the profile's `uprof_` ID being sent in the `anthropic-user-profile-id` header on every request made for that client.